An app that should delete Zoom meetings and do nothing else can request `meeting:delete:meeting:admin`. One that should only create or update them can request `meeting:write:meeting:admin`, and one that should only change settings can request `meeting:write:settings:admin`. The Classic alternative, `meeting:write:admin`, would hand over create, update, delete and settings permissions for the whole account at once. That breadth is the reason Granular scopes exist, according to the Zoom plugin in Anthropic's knowledge-work-plugins repository, which advises following least privilege and asking for just the granular scopes required.